While reviewing an agent that runs on Amazon Bedrock, a team lead notices that one of the tools her engineers defined shows no permission setting at all in Terraform. She wonders whether the read failed or whether the blank has a meaning.

The blank has a defined meaning. In the Anthropic Terraform provider, currently a public beta, the `anthropic_beta_bedrock_agent` data source reads a Managed Agents agent and describes custom tools under `tools.custom`. The attribute `tools.custom.permission_policy` is documented as "Permission policy for this tool. Can be absent when none was set, which means always_allow."

An absent policy on a custom tool should therefore be read as `always_allow`, one of the three nested attributes a policy has, alongside `always_ask` and `auto`. If her review lists the custom tools under `always_allow`, it needs to include those with no policy as well as those that show it explicitly.